**Q: I've got a pretty packed week, so I'm wondering whether the longer setup for the AI governance plugin is worth it. What do I get beyond the 2-minute version?**

The full setup in the ai-governance-legal plugin's cold-start-interview skill (Anthropic's claude-for-legal repository) is described as taking 15 minutes. On top of the role, practice setting and regulatory regimes that the quick setup records, it adds:

- your use-case registry and red lines
- governance tiers
- vendor AI playbook positions
- an escalation matrix
- a house-style template for AI impact assessments (AIAs), extracted from a seed assessment you share
- AI policy commitments, extracted from your actual policy

The last two items come from your own documents, so it helps to have a prior impact assessment and your AI policy ready to share.